A city transit analyst gets a ridership breakdown and immediately asks, "Now split that by weekday." Joon, who wrote the tool, has been answering such requests by starting over: uploading the data again and pasting the earlier exchange into the new prompt.

With Claude Managed Agents he can keep using the session that produced the first answer. A follow-up turn is another `user.message` event sent to the same session ID, followed by another pass over the event stream. The session's container filesystem and its conversation history persist across turns, so the files and the earlier discussion are still there. With the beta methods of the Anthropic Python SDK:

```python
client.beta.sessions.events.send(
    session_id,
    events=[{"type": "user.message", "content": [{"type": "text", "text": "Now split that by weekday."}]}],
)
for ev in client.beta.sessions.events.stream(session_id):
    if ev.type == "session.status_idle":
        break
```

The Claude Cookbook's Slack data analyst bot uses this send-then-stream pattern for every reply in a thread.